**How Anthropic groups its security measures for consumer Claude data**

To protect the data of people on Claude Free, Pro and Max, including when those accounts use Claude Code, Anthropic relies on a variety of industry-standard security measures. The ones it names publicly should not be read as the complete set. Some of the named measures, such as up-to-date anti-malware protection, fall under the heading System Security. Others, such as regular security assessments, belong to the heading Organizational Security.